Priya maintains a warehouse inventory service written in Rust. She wants Claude for Desktop to look up stock levels through it, and she has started hand-writing a loop that reads JSON-RPC messages from standard input and answers them.

She can drop that loop. The Model Context Protocol (MCP) lets a server offer tools, which are functions the model can call with user approval, to a host such as Claude for Desktop. The MCP SDK for Rust is the `rmcp` crate. It has features for server implementation, procedural macros and the stdio transport, meaning communication over standard input and output. Priya enables all three in `Cargo.toml`:

```toml
rmcp = { version = "3.4", features = ["server", "macros", "transport-io"] }
```

The crate needs Rust 1.88 or higher. Because her server will talk over stdio, it must never print to stdout, which would corrupt the JSON-RPC messages.